`anthropic_access` is the activity type under which Access Transparency events arrive on the Compliance API Activity Feed. Each such event records a human view of an organization's covered content by Anthropic personnel. The `activity_types[]` parameter filters the feed to this type, as in the following curl request, which authenticates with a Compliance Access Key:

```bash
curl --fail-with-body -sS -G \
  "https://api.anthropic.com/v1/compliance/activities" \
  --data-urlencode "activity_types[]=anthropic_access" \
  --data-urlencode "limit=50" \
  -H "x-api-key: $ANTHROPIC_COMPLIANCE_ACCESS_KEY" \
  -H "anthropic-version: 2026-10-21"
```